Guests of a boutique hotel chain link their calendar and ride-booking accounts to a concierge agent. The developer has been keeping those tokens in her own database and is tired of maintaining it. She plans to move them to Claude Platform, using plain HTTP calls from a low-code automation tool.

Vaults in Claude Managed Agents fit this job. A vault is the collection of third-party credentials for one end user, registered once and referenced by ID when a session is created, so she no longer runs a secret store.

Her automation steps need one addition. Vaults are in beta on every model, and requests that use them require this beta header value:

```
managed-agents-2026-04-01
```

Picking a different Claude model does not remove the requirement, because no model offers vaults outside beta.